Samuel volunteers for a community choir and maintains its Windows rehearsal app. On busy evenings some singers' pictures fail to appear, and the log shows failure number 3 in some cases and number 5 in others. He wonders whether the two mean different things.

Both concern limits, per the Windows Video SDK example in the Zoom plugin for Claude (`anthropics/knowledge-work-plugins`). They are subscribe fail reasons, passed to the delegate callback `onVideoCanvasSubscribeFail` when a request to render a user's video canvas in a window fails. Reason 3, HasSubscribeExceededLimit, means there are too many subscriptions. Reason 5, HasSubscribeVideo1080POr720PAndOneShare, is described as "Limit reached". The example's callback reports reason 3 this way:

```cpp
case ZoomVideoSDKSubscribeFailReason_HasSubscribeExceededLimit:
    std::cout << "Subscription limit exceeded" << std::endl;
    break;
```

Its `switch` has no case for reason 5, which appears there only in the general log line.